Guest lists change constantly, so a wedding seating planner overwrites the list in an early message whenever someone declines. On Claude Sonnet 5.5 the developer wants the mode that replaces turning thinking off, and also wants the API to discard any reasoning that those edits invalidate.

The two do not combine. Claude Sonnet 5.5's thinking type `"between_tools"` takes the place of `"disabled"`:

```
thinking: {"type": "between_tools"}
```

This type does not accept `block_binding`, and a request that sends both gets a 400. As a result there is no `drop_block` (the mode that drops thinking blocks whose preceding conversation was edited) while `"between_tools"` is in use.

The planner has two choices. It can keep the history append-only, adding each guest change as a new message. Or it can keep editing and strip the `thinking` blocks itself, from the edited turn onward.